An aquarium-care advisor has answered a question about cloudy water, and the server was asked to remember that exchange. Now the hobbyist types a follow-up about filters, and the developer isn't sure what belongs in the second request.

With message threads (a Messages API beta), this is a continue request. It holds only the messages added since the previous response and points to that response's `id`. In Python, where `previous` is the last response:

```python
previous = client.beta.messages.create(
    model="claude-opus-5-6",
    max_tokens=1024,
    messages=[{"role": "user", "content": "Should I replace the filter?"}],
    thread={"type": "continue", "previous_message_id": previous.id},
    betas=["message-threads-2026-08-12"],
)
```

Reassigning `previous` matters, because each turn uses the newest response `id`. `system` and `tools` stay out: the thread keeps the values from the create request, and sending either one on a continue request, even as `null`, returns a 400 error.